**Is it ever sensible to spend every cache breakpoint in one Claude Messages API request, or is that overkill?**

It's sensible for some workloads. A breakpoint is a `cache_control` marker on a block, and prompt caching allows four per prompt. A proven layout marks the last tool definition, the reusable system instructions, the RAG (retrieved document) context, and the final message of the conversation history.

That four-way split suits RAG applications with large document contexts, agent systems that use multiple tools, long-running conversations that must maintain context, and applications that optimize different parts of the prompt independently.

A change invalidates its own segment and everything after it, while earlier segments stay valid. Swap the RAG documents, for example, and the tools and instructions segments are still reused.